**I shipped a Linked billing app at a company that bought prepaid credits. My new employer is invoiced by Anthropic. How much of what I learned carries over?**

The testing phase carries over unchanged: the app starts in testing, with the same test-user list and spend-cap rules. After that, Linked billing (in beta as part of Claude Platform OAuth) treats an invoiced organization's app differently in three places:

1. **Review:** Anthropic doesn't review the app, so publishing makes it live immediately.
2. **Domain:** You prove no domain, you need no homepage to publish, and the redirect URI rule doesn't apply. Client authentication must still be set up first.
3. **Edits:** A change to the live app saves without a domain check, a confirmation, or a review.